An MCP (Model Context Protocol) server author who keeps state across tool calls by returning an ID from one tool and accepting it in others chooses the form of that ID freely. The protocol defines no handle type, method or wire format. The advice on opacity, authorization, expiry errors and cleanup describes how the pattern works best and binds no one. It appears as non-normative "Guidance for servers" in SEP-2567, the Final-status proposal created on 2026-03-11 and titled "Sessionless MCP via Explicit State Handles".